**Q: Isn't putting `compaction` in the request body enough? I figured the parameter alone switches on summarization.**

It isn't enough. On-demand compaction on Claude Platform is in beta, and it requires the beta header `compact-2026-09-04` alongside the parameter. A Messages API request asking Claude to summarize the conversation therefore needs that header plus this field:

```json
"compaction": {"type": "summarize"}
```

The requirement continues after the summary arrives. The response is a signed `compaction` block that replaces the summarized messages, and every later request that carries the block needs `compact-2026-09-04` too. One platform delivers the value differently: on Amazon Bedrock (bedrock-runtime), the feature is available through the InvokeModel API, and you send the beta in the request body.